"Sign now, sort the traffic next sprint" is the plan at a company that makes a lease-abstracting tool on Claude Platform. It already has Legacy ZDR, and several of its client workspaces have no 30-day retention.

With Legacy ZDR, that order is risky. Accepting the end-customer zero data retention (ZDR) terms in the Verification Portal is the action that turns on access with ZDR to the models those terms cover. The access reaches every workspace without 30-day retention in the organizations that serve the company's end customers.

If those workspaces mix eligible and non-eligible clients, both kinds would be in scope once the terms are accepted. On the covered models, though, only eligible business customers may be offered ZDR, and the others stay on standard retention. The team should read "Separate eligible traffic" first and have the admin accept the terms only afterward.